# Worked Example: A Zoom Deal Registration with a PDF Attachment

Suppose a developer is building a tool in which a Zoom partner registers a deal, attaches a PDF and later revises the registration. The Commerce reference in the partner-built Zoom plugin (anthropics/knowledge-work-plugins) lists the Zoom Commerce API endpoints involved. One possible sequence is:

```
GET   /commerce/campaigns
POST  /commerce/deal_registration
POST  /commerce/file
GET   /commerce/files/{associatedReferenceId}/details
GET   /commerce/deal_registrations/{dealRegKey}
PATCH /commerce/deal_registrations/{dealRegKey}
```

The first request, `getCampaigns`, retrieves all valid Zoom Campaigns that a deal registration can be associated with. The second, `createDealReg`, creates the new deal registration for the partner.

The next two belong to the Platform tag, which deals with files in the context of a quote or a deal registration. `uploadFile` uploads the PDF attachment, and `allFileDetails` returns details of all associated files. Should the tool need to download one of them, it calls `GET /commerce/files/{documentReferenceId}`.

The last two requests share a path and differ by method. With GET, `getDealRegDetails` returns the registration's details by registration number. With PATCH, the operation whose ID is `Updatesanexistingdealregistration` updates the existing registration. For an overview screen, the tool could add `GET /commerce/deal_registrations` (`getAllDealRegs`), which returns all valid deal registrations for the partner.

Before implementing any of these, the developer checks scopes. The reference notes that scope names are set per operation and are frequently granular, and it directs readers to each operation's page on the Zoom API Hub for the exact scopes.